# Questions and answers: Archive Session Thread on Amazon Bedrock

These answers concern the beta Managed Agents endpoints of the Claude API on Amazon Bedrock, where a session thread is an execution thread within a session.

**Which request archives a thread?**
Send a POST to `/anthropic/v1/sessions/{session_id}/threads/{thread_id}/archive`. The call targets the one thread named in the path.

**Are the Anthropic headers required?**
No. `anthropic-version` takes a string and `anthropic-beta` takes an array of beta names, and each is optional on this endpoint. Anthropic's example request includes both:

```
anthropic-version: 2026-10-21
anthropic-beta: managed-agents-2026-04-01
```

**Is there an "archived" value for `status`?**
There is not. The `status` field reports current execution status and has four values: `"running"`, `"idle"`, `"rescheduling"` and `"terminated"`. Archiving is recorded in `archived_at`, a date-time that is null when the thread is not archived.

**Which field tells me what model and tools the thread's agent has?**
Look inside `agent`, a snapshot taken when the thread was created. Its `model` is the model that the agent uses, `tools` lists the available tool configurations, and `mcp_servers` lists the MCP servers that the agent connects to. `skills` lists folders of skills with `{session_id}` filled in.

**How do I tell which agent and version that was?**
The same snapshot has `id`, a human-readable `name`, and `version`, the version of the agent from which the snapshot was taken. It also has `description` and the `system` prompt, each null if unset.